**Q: Greptile runs on Opus 4.5, right? Any reason given?**

Yes, as of Anthropic's case study, Greptile's AI code review ran on Opus 4.5. Co-founder and CEO Daksh Gupta gave the company's view: "We believe it to be the best coding model for everything we're trying to achieve with detecting bugs and anti-patterns in code." That is Greptile's assessment for its own purpose, finding bugs and anti-patterns in pull requests. Gupta named two further points in its favor: "The prompt caching works well for our use case, and the integration with MCP has been valuable."